**Finding out who set a status that was later overwritten**

Someone at a bike-rental startup marked a security control Completed in claude.ai, and a colleague has since overwritten the entry. The developer piecing together the history wants to know who made the earlier one and what they wrote.

The entry was a Security posture attestation, a record of how the organization stands on a control. For the name, she can turn to the Activity Feed, which can hold its own separate record of who attested. That record is not deleted when the attestation is replaced or cleared, when the account is deleted, or when the organization is deleted.

The feed cannot supply the wording. Its record never includes the comment, the written answer saved with the attestation. When someone attests again and the save goes through, that comment is kept, replaced, or deleted.